Three requests reach the administrator of a mobile app agency. Developers want to use the iPhone simulator, a project lead wants approvals for tools that write data to be remembered, and an analyst wants a bigger workspace disk.

Claude Desktop v19.9903.0 (2026-12-10) added an MDM (device management) key for each:

- `iosSimulatorEnabled` (boolean) allows the iOS Simulator.
- `mcpWriteToolsAlwaysAllowEnabled` (boolean) allows persistent approvals for write tools.
- `coworkVmDiskSizeGB` (integer) sets the workspace VM disk size.

In JSON, for non-MDM users or Bootstrap remote configuration, she fills in the integer placeholder:

```json
{
  "codeSurface": { "iosSimulatorEnabled": true },
  "mcp": { "writeToolsAlwaysAllowEnabled": true },
  "workspace": { "vmDiskSizeGB": "<integer>" }
}
```

The disk key has a newer name, `workspaceVmDiskSizeGB`. Both names work from 19.28495.0 on. Earlier versions read only the old name, and on Linux they can refuse a whole settings file that holds the new one.